Developers using Claude Code can have permission rules in their own settings, and an organization may want to limit which of those rules apply. The key for that purpose is `allowManagedPermissionRulesOnly`. It is a managed-only setting, meaning the one valid place for it is the configuration the organization deploys, not a user, project or local settings file.